**Granted whole or child by child: two treatments in srt's Windows profile grant**

Anthropic Sandbox Runtime (srt) on Windows (alpha) makes listed profile directories readable to sandboxed commands, while an exclusion list names paths that must stay unreadable. Which treatment a directory receives depends on whether an excluded path could lie beneath it.

| | Granted whole | Granted child by child |
| --- | --- | --- |
| When | No excluded path could lie beneath | An excluded path could lie beneath |
| Entries | One inheriting entry | Children granted one by one, each file through its own entry |
| The directory itself | Readable, including later installs at once | Can be listed and passed through |

The child-by-child group consists of `.cargo`, `.config\git`, `.gradle`, every child of `%LOCALAPPDATA%` and of `%LOCALAPPDATA%\Microsoft`, and every application directory directly under `%LOCALAPPDATA%\Programs` and `%LOCALAPPDATA%\Microsoft\WinGet\Packages`, where an application may keep an embedded browser profile. `Programs\nodejs`, VS Code, `pnpm` and Volta fall in it. The profile directory and directories on the way to a listed or excluded path, such as `AppData` and `AppData\Local`, can likewise be listed and passed through, but their other files are not readable.

Because of this split, nothing the exclusion list matches ever sits under a directory granted whole. An excluded item that is deleted and created again, or replaced by a rename, does not become readable. The list matches what it names and no deeper, however: its browser rules cover `EBWebView` and `<exe>.WebView2\EBWebView` directly in an application's directory, so `Programs\Vendor\App\EBWebView` is unmatched and is readable if `Programs\Vendor\App` is granted whole.

Directories a user adds to the grant follow the same rule. One lying above an excluded path is admitted and granted child by child, while an excluded path, anything inside one, the temporary directory or anything in it is refused.